Real-estate agents using a listing-description tool want to watch the copy appear on screen, and the tool must also save the finished reply to the property record. Its Python developer currently glues text fragments into a string by hand. The Anthropic Python SDK's recommended helper for streaming Claude API responses, `client.messages.stream(...)`, covers both needs because it accumulates state while the response arrives. Its `text_stream` yields the text incrementally for display, and `get_final_message()` returns the accumulated message for storage.

```python
with client.messages.stream(
    model="claude-opus-5-6",
    max_tokens=64000,
    messages=[{"role": "user", "content": "Describe a two-bedroom lake cottage"}]
) as stream:
    for text in stream.text_stream:
        print(text, end="", flush=True)
    message = stream.get_final_message()
```

With the helper doing the accumulation, the hand-written string concatenation can be deleted.